**Q: I figured an output style in Claude Code is a small formatting tweak layered on top of the normal system prompt. Have I got that right?**

A: No, it is a bigger change than that. An output style is injected into the system prompt at session start and overwrites the default system prompt. It is never compacted, and Anthropic rates its context cost as high because it occupies the context window.

Anthropic recommends output styles for significant role changes, such as turning a code assistant into a general assistant. For tone, response length or formatting preferences, its June 2026 article on steering Claude Code points to a different method, appending the system prompt.